**My script makes one cost query with a Claude for Government tenant usage key, follows the pages, and gets a 429 partway through. It's only one query, so why am I being limited?**

The limit counts requests, and every page of results is a separate request. Tenant usage keys, which are in beta and read usage and estimated cost across organizations through the Analytics API, allow at most six requests per minute across all of the tenant's usage keys. A query that returns ten pages therefore takes ten requests, and fetching them all within a minute passes the limit. Any request over the rate limit gets a 429 error. Space out the page fetches so that no more than six go out per minute, with no more than two running at once.